Preserved thinking's `error`-mode message (Claude Messages API, `prefix_mismatch_behavior` set to `"error"` under the beta header `thinking-binding-controls-2026-08-01`) puts into prose the diagnosis that the unpublished `anthropic-thinking-prefix-mismatch` response header carries. It serves code that has no access to headers. The last sentence usually points to the first path in the request that changed since the thinking block was created. Its wording depends on the kind of edit, and some messages omit it. One example of that ending:

```text
Content that preceded this block when it was created is missing from this request, starting at `messages.2`.
```